Whether to ask Claude to verify its own answer depends on the model. For Claude Opus 5, leave the request out: it already checks its work well, so the added instruction can cause over-verification, meaning more tokens and longer waits. For other current models, among Claude 4.6 and later and Claude Haiku 4.5, the request reliably finds errors, particularly in coding and math tasks. The device in question is the self-check instruction, appended to a prompt in words such as "Before you finish, verify your answer against [test criteria]."